Claude has started answering in a fantasy football channel at a craft brewery group, and nobody in IT put it there. The explanation is simple: with Claude Tag, which puts Claude in Slack, any member can invite Claude to a public channel.

The brewery wants Claude only in the sales and production planning channels. The fix has two halves. Claude is turned on in each approved channel, by setting up that channel through the Claude Tag API with `enabled` set to `true`. Claude is then turned off by default, so every other channel inherits "off". The approved channels come first, because turning the default off also turns Claude off in channels that are in use. The Claude Tag API is in beta and is available to Claude Enterprise organizations only.